A teammate reports that a lower effort level cut cost on a Claude app's eval with no loss in score. Four questions come before accepting the report. Was the model id logged from the response rather than from the config? Does every case carry usage fields? Does the eval surface report usage at all? Was scoring that retries a case and accepts either attempt switched off? The answers are the arm's wiring receipts, and a cost-reduction search does not count a number as evidence without them.